A clinical researcher who runs trials has never used an AI tool and worries that any training will assume he can program. His free time comes in short gaps between patient visits. The Claude Academy course AI Fluency for Scientists (beta) suits him. It is meant for working scientists in the life sciences, whether their work is at the bench, computational or clinical, and it needs no prior AI experience. Every lesson takes between 2 and 7 minutes, so one fits into a short break. Most lessons are hands-on exercises done in Claude, which means he learns mainly by trying prompts himself and watching what comes back.